The `bedrock-mantle` endpoint, formally Claude in Amazon Bedrock, made the Messages API available on Amazon Bedrock as a research preview on April 7, 2026. Its path was:

```
/anthropic/v1/messages
```

It used the same request shape as the first-party Claude API and ran on AWS-managed infrastructure with zero operator access. At that launch it was available in `us-east-1`, and customers requested access by contacting their Anthropic account executive.